An `mcp_server_url` that fails to match the agent's declared server `url` causes no failure at session creation in Claude Managed Agents (beta). The field sits on a credential in a vault, a registered collection of credentials, and says which Model Context Protocol (MCP) server the credential is for. With no matching credential, the connection is attempted unauthenticated. If the server requires authentication, the session then emits a `session.error` event of type `mcp_authentication_failed_error`.